The lawyer for a design studio has three things to protect: a registered logo, a registered illustration and a shop name that was never registered. He needs to know which details to gather for each before a demand letter is drafted. The cease-desist skill in the ip-legal plugin (Anthropic's claude-for-legal repository) lists what a cease-and-desist letter states in part 5, "The right," for each kind.

For a trademark such as the logo, the letter gives the registration number, class, first-use date and registration status. For a copyright such as the illustration, it gives the registration number, title, year and a description of the work. The shop name rests on common-law rights, so the letter gives the first-use date, the geographic scope and evidence of acquired distinctiveness.